Several family members share one iPad running a homework helper, and the developer hoped the credential used to reach Claude would reveal which child is asking, so each could have a separate history.

It won't. In Claude for Foundation Models (beta Swift package, OS 27 betas), App Attest authentication identifies the app, not the person using it. The access tokens Anthropic issues carry no end-user identity, so profiles, histories and any other per-user logic belong in the app's own code.

The tokens are narrow in other ways too. Each is scoped to the developer's workspace, expires after 1 hour, and can do only two things: send messages and count tokens. The package requests new tokens as old ones expire, so the one-hour lifetime needs no handling, but telling the children apart remains the app's job.